**Copied `server.config` unchanged and 0.20.0 won't start**

*Kubernetes, self-hosted Claude Managed Agents, our own authorization service in place of built-in roles. I carried `server.config` over as is, including `auth.server/authorizer@v1`. Release 0.20.0 doesn't come up. Related?*

That entry is enough to stop it, because 0.20.0 doesn't start with `@v1`. In the new release's settings, which are `server.config` on Kubernetes, change `auth.server/authorizer@v1` to `auth.server/authorizer@v2`.

Leave the old release's files alone. The old release accepts only `@v1`, so the two releases need different values. Before you bring 0.20.0 up, confirm that your authorization service already has the new action names, since deny rules written for the old names don't deny the new ones.